**Moving an agent update from the Claude API to AWS**

Anyone porting an Update Agent curl call for Managed Agents (beta) from `api.anthropic.com` to Claude Platform on AWS swaps the credentials along with the host. The header `Authorization: Bearer $ANTHROPIC_API_KEY` is dropped. In its place come an AWS access key ID and secret access key passed to `--user`, a session token in `x-amz-security-token`, and the option `--aws-sigv4 "aws:amz:$AWS_REGION:aws-external-anthropic"`. Together they authenticate the request through AWS Signature Version 4, or SigV4.